**Second-try success**

A coding agent built on the Claude API fails an eval case, the runner repeats the whole case, and the repeat succeeds. There are now two grades for one case, and the runner has to know which of them counts. Usage from both attempts is added up either way. By default the case stays a fail, because it passed only on retry; this default is called strict.